**What counts as a changed `skills` entry in Claude for M365**

A `skills` entry from the bootstrap endpoint prompts Claude for M365 (the Claude Office add-ins on third-party platforms) to load the array again when it might have changed. With `sha256`, that means a different `sha256`, `name`, or `description`; a new `url` alone doesn't count. With inline `content` and no `sha256`, it means different `content`, `name`, or `description`. A `url` without `sha256` always counts. Added, removed, reordered, or previously failed entries count too. Past the 200-skill limit, only a change in the number of entries counts.